A build engineer, Hyun-woo, wraps single shell commands in a Windows sandbox without opening a longer-lived session first. He asks whether those one-off commands count as activity when he wants to change what the sandbox may read from his profile.

They count. In Anthropic Sandbox Runtime (srt) on Windows (alpha), every session counts as running, whatever it was given, because `initialize()` registers the session with `srt-win`. A command wrapped with no session behind it registers itself for as long as it runs. The cost is one more acquisition of `srt-win`'s lock per such command.

This matters to Hyun-woo because srt writes, refreshes and removes the profile read grant only while none of the user's sandbox sessions or commands is running. One of his standalone commands still in progress will make `srt-win profile grant` write nothing and fail.